**Q: I clicked Connect Claude account for Claude Tag, the browser page refused, and then Claude sent me a Slack DM saying "This workspace is connected to a different Claude organization". What's mismatched?**

The Claude account you tried to connect belongs to a different organization than the one your Slack workspace is paired with. Claude Tag pairs a workspace with a Claude organization, and the account you connect has to come from that organization. Select **Connect Claude account** again using an account from the paired organization. Check your browser before you do: if it's signed in to another Claude account, sign out at claude.ai first.